**I'm on a paid Claude plan, and I assumed my usage just refreshes every five hours and that's it. Right?**

That covers only one of two limits. Paid Claude plans have two types of usage limit. The first is a session limit, which resets every five hours. The second is a set of weekly limits, which reset once every week. The five-hour reset you have noticed belongs to the session limit alone, and the weekly limits follow their own schedule. One exception applies: verified Ultra accounts don't have the five-hour limit. To check where you stand, open Settings > Usage, which shows your current session's usage and your next weekly reset time.